An independent studio is making a multiplayer board game in a game engine and wants players to see each other's faces at the table. Its founder, Marek, also plans a companion Mac app where a host runs tournaments in a window of the studio's own design.

These are two separate guides in the Zoom plugin for Claude. The plugin's `build-zoom-video-sdk-app` skill, its reference for building custom video sessions on Zoom Video SDK, describes the Unity Video SDK as a wrapper for game-engine integration with scene-driven UX. It describes the macOS Video SDK as serving native desktop apps with custom session windows.

If the game is built in Unity, Marek's programmers would start from `unity/SKILL.md`. The host app for the Mac would follow `macos/SKILL.md`, since it is a native desktop application with its own session window.